**`unset ANTHROPIC_API_KEY`: first of three admin sign-in commands**

`unset ANTHROPIC_API_KEY` clears the API key from the shell before a platform gets admin access for Enterprise Frontier Safeguards (EFS, beta) storage setup on Google Cloud. A login and a token export follow it:

```bash
unset ANTHROPIC_API_KEY
ant auth login --profile admin --admin
export ANTHROPIC_AUTH_TOKEN=$(ant auth print-credentials \
  --profile admin --access-token)
```

After these commands, the Python SDK calls that register keys and save buckets use `anthropic.Anthropic()` with no arguments. The exported token is short-lived, so rerun the last command whenever a call returns a 401 error.